**An example MCP sampling model preferences object**

This model preferences object shows how a Model Context Protocol (MCP) server steers model choice in sampling, the feature for requesting LLM completions through the client:

```json
{
  "hints": [
    { "name": "claude-3-sonnet" },
    { "name": "claude" }
  ],
  "costPriority": 0.3,
  "speedPriority": 0.8,
  "intelligencePriority": 0.5
}
```

The first hint prefers Sonnet-class models, and the second falls back to any Claude model. The values mark speed as very important, cost as less important and capability needs as moderate. The client still makes the final selection. Sampling is deprecated as of protocol version `2026-07-28`.